Deleting a field of a Contentful content type and disabling one are handled by separate tools, `delete_content_type_field` and `disable_content_type_field`. For the content type as a whole, there are `create_content_type` and `delete_content_type`. These four are among the tools named on the Claude marketplace listing with the tagline "Manage your content from Claude," which belongs to the Contentful MCP plugin.